**Making Claude open the file before it explains the file**

When someone asks a coding agent what a particular module does, the answer should rest on that module's contents. Claude's latest models, Claude 4.6 and later included, are less prone to hallucination and give more accurate answers grounded in the code. To strengthen this, instruct Claude not to guess about unopened code, to read whichever file the user names first, and to look through relevant files ahead of codebase questions. Claims made without investigating are allowed only when Claude is certain. Anthropic's sample wraps these instructions in `<investigate_before_answering>` tags.